**Q: Migration audit before we switch to Claude Sonnet 5.5. I've removed forced `tool_choice` from our live request code. Anywhere else to grep?**

Two more places: your token-counting calls and your batch jobs. Claude Sonnet 5.5 returns a 400 for `tool_choice` `{"type": "any"}` and `{"type": "tool", "name": ...}`, and that rejection also happens on `count_tokens` and in Batches. The error text is `tool_choice: type "tool" and "any" are not supported for this model.`

The same holds for Claude Sonnet 5.6, Claude Opus 5.5 and 5.6, Claude Fable 5.1 and 5.2, and Claude Mythos 5.1 and 5.2. If a cost estimator or a nightly batch builder keeps its own copy of the request template, change it there too. Use `{"type": "auto"}`, ask for the tool in the prompt, and check that a call was made.